**Which xTiles Tool Fits? A Guide for Resuming Work in Claude**

The Claude marketplace listing for the xTiles plugin says that any xTiles project can be brought back into a chat with its current state, so that a new conversation picks up where the work stopped. This guide sorts the plugin's lookup and task tools by need, going by their names.

**If the project has to be found first,** there are two options: `xtiles_list_projects` and `xtiles_search_projects`.

**If content has to be read,** the choice depends on the object:
- For a project, use `xtiles_get_project_content`.
- For a view, use `xtiles_get_view_content` or `xtiles_get_view_content_with_project`.
- For a collection, use `xtiles_get_collection_content`.
- For a planner, use `xtiles_get_planner_content`.
- For a page layout, use `xtiles_get_page_layout`.

**If the question is about tasks,** five tools apply. Reading is handled by `xtiles_list_tasks` and `xtiles_get_task`. Changes are handled by `xtiles_create_tasks`, `xtiles_update_task` and `xtiles_delete_tasks`. The get and update tools are named with the singular "task," while create, list and delete use the plural. Tasks are the only object with an update or delete tool in the plugin's list.

**If a workflow is needed,** the pair is `xtiles_list_workflows` and `xtiles_get_workflow`.

**If the question is about people,** three user tools are available: `xtiles_get_current_user`, `xtiles_get_user_timezone` and `xtiles_search_users`.